# API or claude.ai? Choosing where to change a Claude Tag Bundle credential

A Claude Tag Bundle holds credentials that let Claude work with outside services from Slack. Two places can change them: the claude.ai interface and the Claude Tag API, which is in beta and available to Claude Enterprise organizations only. Four questions settle which one fits.

**Is your organization allowed to add or update credentials?** Some can't. These are called organizations with restricted changes, and organizations that store data outside the US are among them. Confirm this before building any automation that creates or edits credentials.

**Can the API change this Bundle at all?** Certain Bundles change only in claude.ai. The Bundle that an on-call setup attaches is one of them.

**Is the credential read-only?** A credential whose `read_only` field is `true`, such as one of a type that the API can't add, can't be updated or deleted through the API. Remove it in claude.ai. Every other credential can be deleted through the API by its ID.

**Does another system store the credential's ID?** If so, prefer the API for secret changes, because an API update leaves the ID as it was. A person who replaces the secret in claude.ai causes a new ID to be issued, and requests for the previous ID then return `404`. Listing the Bundle's credentials reveals the replacement.

Where a credential was created doesn't limit the API's reach. A credential that a colleague entered by hand in claude.ai can still be updated or deleted by any key that has the `write:claude_tag` scope, unless it's read-only. Keep the group of people who hold such a key small.